A tester at a real estate agency's software vendor files three crash reports against a video-tour app that builds cleanly. Each report names a different .NET exception, and the developer wants a likely cause for each.

The Video SDK Windows guide in the partner-built Zoom plugin (Anthropic's knowledge-work-plugins repository) lists three runtime errors for C++/CLI wrappers around native libraries:

- An `AccessViolationException` in a callback means the garbage collector moved the managed object. The fix is `gcroot<T^>`, a GC-safe reference, in the native handler.
- An `ObjectDisposedException` means the wrapper was used after Dispose. The fix is to check the `m_disposed` flag.
- A `BadImageFormatException` means an x86/x64 mismatch. The fix is to match the Platform Target to the native SDK.

For the first error, the guide declares the handler's member like this:

```cpp
gcroot<MyLibraryWrapper::ManagedWrapper^> m_managed;  // GC-safe ref
```